One eligibility mark on a user profile, but separate terms and a separate workspace: that is how a platform's option to serve an eligible Claude customer without Enterprise Frontier Safeguards (EFS) is set up when the customer gets zero data retention (ZDR) instead. The platform sets up the ZDR terms and workspace and marks the customer. That route changes for platforms whose customers apply to Anthropic directly, since those end customers go through their own application process for ZDR.